Aiko's Claude Code mod, an add-on whose hooks run during a session, is meant to pop up a side view of test results without anyone asking. She works in a narrow split terminal. The code that opens the view runs, but nothing shows up.

The call involved is `$.ui.open`, which opens a pane, and its result explains a missing pane. When `isPlaced` in the result is `false`, the start of `reason` says why. Aiko checks and finds that `reason` begins with `unasked below`.

That case has two fixes. She can open the pane from a command or a button, or she can use a wider terminal. Other reasons call for other fixes. For example, `no-surface` means that nothing is attached to draw on, so she reads the start of `reason` before changing her code.